**Hiding "Cooked for 1m 6s" in Claude Code**

Messages such as "Cooked for 1m 6s" report the duration of a turn in Claude Code. Release 2.1.7, which also let users give feedback at the moment of accepting a permission prompt, added a way to hide these duration messages. The setting for it is `showTurnDuration`.